**Reviewing our Claude compliance credentials. What are my options for finding out what an existing key is allowed to do?**

Three signals reveal the scopes on a Compliance API key you already hold.

The first is the prefix: `sk-ant-admin01-` marks a Console Admin API key, and `sk-ant-api01-` marks an Enterprise Admin API key, the type that Compliance Access Keys belong to.

The second is the settings UI. For a Compliance Access Key, open the API settings page in claude.ai (`claude.ai/admin-settings/api-access`), go to **Keys**, and read the **Scopes** column. Console Admin API keys have no selectable scopes.

The third is an error. A call beyond the key's scopes returns a 403 whose message begins `Missing required scopes` and lists the key's scopes after `Got:`.